**High-risk settings in tres-settings-management**

The `tres-settings-management` skill in the TRES Finance plugin for Claude Code tells Claude to flag six settings as potentially dangerous and add a warning:

- `costBasisStrategy`: changing it mid-period can cause recalculations across the entire org.
- `disableAutoCommit`: stops all automatic data processing.
- `skipCostBasis`: disables cost basis entirely.
- `commitStrategy: SKIP_ALL`: fully disables a platform's data pipeline.
- `enableMultiEntity`: a structural change that is hard to reverse.
- `allowShort`: enables short positions in cost basis.